An event can enter a litigation timeline only if it appears in the documents or has been captured as a fact in the matter's `matter.md` file or in the plugin configuration. Anything without that support is left out rather than invented. An absent event may still be noted under "Gaps", the heading where the chronology records what is missing. Claude receives this instruction from the /chronology skill in the litigation-legal plugin, published in Anthropic's GitHub repository anthropics/claude-for-legal.